Student data protection in US K-12 schools is addressed partly through account terms in Anthropic's offering for teachers. A district account comes with a data privacy agreement and with K-12 terms that cover the whole school or district, while an individual educator's account carries terms aligned with FERPA. Both arrangements belong to Claude for Teachers.